A product manager at a small software firm has an investor call on the morning of Anthropic's developer gathering in Tokyo. She wants to move the call so that she can hear the first talk of the day, and she needs to know when it starts and who is speaking.

The agenda for Anthropic's Code with Claude event in Tokyo scheduled the opening keynote for 09:00–10:00 on the main stage. Four Anthropic speakers were listed for it: Angela Jiang, Cat Wu, Dianne Penn and Katelyn Lesse. Check-in and breakfast filled the hour before, from 08:00 to 09:00, and a morning break followed from 10:00 to 10:30. To collect her badge and hear the whole keynote, she would need to keep her morning clear until 10:00, and the half-hour break gave her a free slot before the next sessions began at 10:30.